**Before and after: four field rewrites for Claude Opus 5.6 structured outputs**

An inventory service describes its parts in a schema and wants Claude Opus 5.6 to fill it through structured outputs, which hold a response or a tool's input to a JSON schema. Four fields had to change.

**Stock per warehouse.** Before, the Python SDK's Pydantic model declared a dictionary like `dict[str, float]`. The SDK sends such a field as an object with no keys, so it comes back as `{}` and raises no error; `z.record()` in the TypeScript SDK behaves the same way. Listing the keys is one fix. The warehouse names vary, so the field became an array:

```json
{
  "type": "array",
  "items": {
    "type": "object",
    "properties": {"key": {"type": "string"}, "value": {"type": "number"}},
    "required": ["key", "value"],
    "additionalProperties": false
  }
}
```

**Optional supplier note.** Before, it carried OpenAPI's `nullable`, which returns a 400 on Claude Opus 5.6 and Claude Sonnet 5.6 because it isn't a JSON Schema keyword. After, it reads `"type": ["string", "null"]`. A field built on `enum`, `const` or `allOf` would take `anyOf` with `{"type": "null"}` instead.

**Sub-assemblies.** Before, a part contained parts of the same definition. Recursive schemas are unsupported, so each part now lists the IDs of its components. Non-recursive `$ref`/`$defs` remains usable, together with `anyOf`, `allOf`, `enum` and `const`.

**Pack size.** Before, it was an integer with `multipleOf`. The integer type stays, being one of the accepted types (object, array, string, integer, number, boolean, null). The constraint went, since `multipleOf`, `minimum`, `maximum` and complex array constraints aren't supported.